`_log.yaml` is the portfolio ledger of the litigation-legal plugin in Anthropic's claude-for-legal repository, with one entry per matter. The plugin's README calls it the source of truth for portfolio state and advises keeping it clean. Closed matters are not removed from the file. They stay in `_log.yaml` as searchable history, and the `/portfolio-status` command filters them out of active rollups by default.